Every RFC at a data engineer's company follows the same house format, and she wants the one she is writing with Claude to match it. Anthropic's doc-coauthoring skill, an instruction file in the anthropics/skills GitHub repository, covers this during Context Gathering, its first stage.

When a user provides a template or mentions a doc type, the skill directs Claude to ask whether they have a template document to share. What happens next depends on how the engineer shares it. If she gives a link to a shared document, Claude is told to fetch it using the appropriate integration, that is, a connected tool such as Google Drive or SharePoint. If she provides the template as a file, the instruction is simply to read it.